**Q: Archiving doesn't delete anything, so a "bulk archive" button in the Claude Agent SDK email-agent demo should just be a normal main action, right?**

Not by the demo's guidelines. The Actions Specification (v2) lists bulk archive next to delete as an example of a destructive or risky action, and those take the `danger` style.

An action's `style` field has three values. Use `primary` for the main recommended actions, as in the example of sending ACME Corp a reminder for an overdue invoice. Use `secondary` for optional or alternative actions. Use `danger` for destructive or risky ones. The agent chooses among them when it creates an action, following the guidelines in its system prompt, and the button then appears blue, gray or red respectively.